A person who needs a campaign tracker or a hiring budget can ask Claude for one and have Claude build it as a spreadsheet. The result can include tabs, formulas, formatting and drop-downs, all produced from the prompt. Anthropic calls this capability Claude Sheets, part of the Artifacts feature in Claude, and announced its beta on November 10, 2026.